When no connection forms between your stack and the tunnel edge, open the cloudflared logs before anything else. That is the starting point for an MCP tunnel, available on Claude Platform in research preview, that fails to connect. One frequent explanation is a credential problem: the value was never supplied, is past its expiry, or picked up an error during copying. The credential in question is `TUNNEL_TOKEN`.